The `ai-readiness` skill, titled "Portfolio AI Readiness", is part of the private-equity vertical plugin in Anthropic's GitHub repository anthropics/financial-services. It scans a private equity portfolio for the highest-leverage AI opportunities and ranks where operating-partner time should be deployed. To do this, the skill ingests quarterly updates and financials across multiple portfolio companies, identifies the quick wins available at each company, and stacks them into a single ranked action list.